**Update RBAC Group (Claude API)**

Update RBAC Group is a beta Organization endpoint of the Claude API that changes the name of an RBAC (role-based access control) Group. It uses the POST method on the group's own path. One class of group is excluded: a group provisioned by an identity provider, marked with source type `"scim"`, cannot be modified via the API.

```
POST /v1/organizations/rbac_groups/{rbac_group_id}
```